The Activity Feed entry `claude_chat_tags_updated` is what to read in the Compliance API when you want to follow edits to the tags on Claude Enterprise chats. It matters because editing a tag might leave the chat's `updated_at` timestamp as it was, and a sync driven by that timestamp can then skip the edit. The activity has a gap of its own: it is not recorded when a chat is moved into a project or out of one.